**Checking a mod's pane without opening a session**

Priya maintains a Claude Code mod that shows a tabbed pane. After every change she starts a session, opens the pane, clicks around and checks it by eye, which is slow and easy to skip.

An automated TypeScript test run with `claude plugin test` can do the clicking. Inside a test, `$.ui.mount` draws one of the mod's render sites, such as a pane, by running the mod's own `ui.render` hook. It returns a handle with methods to press, type into and find the elements that were drawn. No session, sign-in or network is involved.

```typescript
import { expect, test } from 'claude-code/testing'

test('pane draws its tab button', async ($, on) => {
  on('store.get', () => ({ value: undefined }))
  const ui = await $.ui.mount({
    plugin: 'hello-tabs', component: 'Pane', requestId: 'hello-tabs',
    surface: 'terminal', viewport: { columns: 100, rows: 30 },
    props: { title: 'Hello tabs', isFocused: true, bodyColumns: 60,
      placement: 'inline', scroll: { offset: 0, bodyRows: 10 }, view: {} },
  })
  expect(await ui.find({ key: 'tab-two' })).toBeDefined()
})
```